**Dead server, dead bot or hung bot in Agent Battle**

Three symptoms in the Agent Battle Minecraft workshop lead to one remedy. The server has died if `java` is absent from the process list. The bot has died if `node bot.js` is absent, which often follows a heap out-of-memory error after a long run or a kick from the server. The bot has hung if its process is alive but its state cannot be reached. According to the `cwc-fix` command in anthropics/cwc-workshops, each of these is handled by running `./setup.sh --restart`.